**Planning to split customer traffic by workspace?**

Using workspaces to keep eligible customers' traffic apart from everyone else's adds a requirement to Claude Platform's end-customer eligibility check for zero data retention (ZDR), a check that covers certain models. It joins the other prerequisites: accepted terms, a list of your customers, a user profile for each customer you mark, and credentials. The added requirement is Legacy ZDR, and there is separate guidance for companies that lack it or can't tell.